The finance director at a retailer wants to know whether the money engineering spends on an AI coding tool is paying off, and she has asked the head of developer tooling for something she can evaluate.

For teams running Claude Code on Google Cloud, the October 27, 2026 claude.com article on managing costs and demonstrating ROI gives a sequence. First, track actual use, for example through Claude Code's OpenTelemetry metrics on sessions, tokens, commits and cost. Next, correlate those metrics with the value the organization gets, such as PR cycle time or deployment frequency compared against a baseline from source control and tickets. According to the article, the results can then be handed to the stakeholders who need to analyze the return on investment and business impact of Claude Code. The finance director is one of those stakeholders.